Carlos coordinates events for a trade association. He wants a weekly status report that follows an existing layout, is short enough to pass along, and appears without his asking each time.

Claude Duet, a proactive agent in research preview, can work out which apps to use by itself, but Carlos can steer it by adding a line to his message. There are three kinds of direction he can give:

- Where to look and which apps to use: "Use last month's report in my Drive as the template."
- What result he wants back: "Turn what you find into a one-page summary I can forward to my team."
- A recurring schedule: "Do this every Friday afternoon."

When Claude Duet runs a task he has scheduled, it won't always ask first before taking important actions like sending an email.